**What values go in `anthropic-beta` and `anthropic-version` when fetching a Managed Agents deployment run?**

Anthropic's example requests for the beta Get Deployment Run endpoint use `anthropic-beta: managed-agents-2026-04-01` and `anthropic-version: 2026-10-21`. A deployment run is the record of a single execution of a deployment, retrieved with `GET /v1/deployment_runs/{deployment_run_id}`.

The same pair of values appears in all three examples: the Claude API, Claude Platform on AWS, and Google Cloud (Anthropic managed). Both headers are listed as optional for the endpoint, yet each example sends them. In curl on the Claude API they look like this:

```bash
curl https://api.anthropic.com/v1/deployment_runs/$DEPLOYMENT_RUN_ID \
    -H 'anthropic-version: 2026-10-21' \
    -H 'anthropic-beta: managed-agents-2026-04-01' \
    -H "Authorization: Bearer $ANTHROPIC_API_KEY"
```